# Self-Check: True or False on Managed Agents Webhook Status

Claude Managed Agents can notify a developer's HTTPS endpoint of major events, such as a session terminating or reaching its budget, so that the developer does not need to poll. These notifications are webhooks, and a session is a long-running interaction with an agent. Decide whether each statement is true, then read the answer.

**1. Running the agent on `claude-sonnet-5-6` instead of `claude-sonnet-4-6` moves webhooks out of beta.**

False. The beta status holds for every model, those two included, and general availability has not been reached on any of them.

**2. Every Managed Agents deployment is excluded from zero data retention (ZDR).**

False, by one exception. Managed Agents is marked not eligible for ZDR, and webhooks share that status, but self-hosted Managed Agents under Legacy ZDR is excepted.

**3. The self-hosted exception also extends to HIPAA.**

False. That exception belongs to the ZDR status only. Managed Agents is not eligible for HIPAA, and the rule reaches all of its sub-features.

**4. Webhooks count as one of those sub-features.**

True. Webhooks are part of Managed Agents, so they are not eligible for HIPAA either.

**5. Only `/v1/sessions` falls under these data handling terms.**

False. Three endpoints are covered: `/v1/agents`, `/v1/sessions` and `/v1/environments`. For each of them the status is the same, namely no ZDR eligibility apart from self-hosted Managed Agents under Legacy ZDR, and no HIPAA eligibility.